**Q: Does polling an environment for work always give me an object? My type checker complains when I use the result directly.**

Your type checker is right. In the Anthropic Python SDK, the beta method `client.beta.environments.work.poll(environment_id, **params)` is typed as `Optional[BetaSelfHostedWork]`, which means it may return `None`. It sends a GET to `/v1/environments/{environment_id}/work/poll`. Test the value before you touch it:

```python
work = client.beta.environments.work.poll(environment_id)
if work is not None:
    print(work)
```

If what you want is statistics about the queue and not a work item, use `client.beta.environments.work.stats(environment_id)`. That one issues GET `/v1/environments/{environment_id}/work/stats` and gives you a `BetaSelfHostedWorkQueueStats` object, and its signature takes only the environment ID.